A teacher using AI on a task chooses which parts the AI touches and shapes the way it responds. Afterward the teacher evaluates the result and fully owns whatever final output is produced. Claude Academy's course AI Fluency for K-12 Educators calls this staying in the driver's seat, and it is the educator's role in the 4D workflow of Delegation, Description, Discernment, and Diligence.